The `supplier-escape-to-alternate-source` chain in Anthropic's Claude for Manufacturing plugin ends when the RFQ (request for quotation) package is released, though the sourcing event goes on. From there `supplier-quote-request` provides one email draft per supplier for the buyer to send, response tracking and chases, the returned bids read into one shape and compared, and a recommendation. The buyer decides, and the skill records who and when. None of this is a third gate of the chain.